**Region, model check and pins in the Amazon Bedrock wizard**

The Claude Code Amazon Bedrock wizard asks for your region, verifies which Claude models your account can invoke, and lets you pin them. Its choices are not permanent. After signing in, run `/setup-bedrock` at any time to reopen the wizard and change your credentials, region, or model pins. On a repeat run, the model pin step starts from the models you currently have pinned.